**Q: My impression is that extraordinary items are gone under US GAAP but still allowed under IFRS. Is that how the financial-statements skill in Anthropic's finance plugin treats them?**

No. The skill states that extraordinary items are prohibited under both US GAAP and IFRS. That statement is part of its income statement presentation requirements, which cite ASC 220 / IAS 1. The same requirements say to present all items of income and expense recognized in a period and to present operating and non-operating items separately. Income tax expense is shown as a separate line. Discontinued operations are presented separately as well, and they are shown net of tax.